The Claude Opus 5.5 System Card and the Claude Sonnet 5.5 System Card are two separate documents, each giving detailed documentation of one model, and their URLs take different forms. The Opus card follows the domain directly: https://www.anthropic.com/claude-opus-5-5-system-card. The Sonnet card has a `/document/` segment in its path: https://www.anthropic.com/document/claude-sonnet-5-5-system-card.